**How textual MCP tool output reaches Claude (TypeScript)**

Textual output from a Model Context Protocol (MCP) tool can arrive directly or inside a resource, and MCP's TypeScript client tutorial (TypeScript MCP SDK 2.0.0 or higher) sends both forms to Claude as Messages API text blocks. Direct text is forwarded like this:

```typescript
content.push({ type: "text", text: block.text });
```

A resource that carries text contributes that text:

```typescript
content.push({ type: "text", text: block.resource.text });
```

The first line handles blocks of type `text`. The second handles blocks of type `resource` that pass the test `"text" in block.resource`. Both belong to the `toolResultContent` function.